# Claude Desktop 5.11492.0: continuing after a configuration change

Claude Desktop 5.11492.0 or later can continue an SSH remote session's turn after a change to the managed configuration. When that configuration changes, Claude Desktop may be unable to rejoin the Claude Code engine running on the host, and it can replace that engine even while a turn is in progress. From this version on, the app can then tell Claude to continue the turn on the new engine, even if the user quit the app earlier and never reopens the session.